**Which `betas` value goes with `fallbacks`?**

A Python developer who adds `fallbacks` to a Claude Messages API request, so that refusals are retried on another model, also has to send a beta identifier. It belongs on every such request, including later turns of a conversation. The Python SDK takes it through the `betas` argument of the beta client method:

```python
client.beta.messages.create(..., betas=["server-side-fallback-2026-07-01"])
```

That string, `server-side-fallback-2026-07-01`, is the beta for server-side fallback, a feature that is in beta status.